`max_edge=2576` and `max_tokens=4784` are the arguments that Python coordinate rescaling helpers need for high-resolution-tier Claude models. They replace the standard-tier defaults, `max_edge=1568` and `max_tokens=1568`. The first is the limit on each side of the image and the second is the visual-token limit. Here they go to `to_relative_coordinates`, a helper in your code that converts a returned pixel into [0, 1] fractions:

```python
rel_x, rel_y = to_relative_coordinates(
    x, y, original_width, original_height, max_edge=2576, max_tokens=4784
)
```

Limits from the wrong tier recover the wrong resized size and silently shift every coordinate from the Claude API response.